A wedding-planning service already has a "Catering lead" agent that delegates to a menu drafter and a cost estimator. Now the developer wants to reuse it unchanged as a helper beneath a new "Event lead".

Claude Managed Agents multiagent sessions (beta) allow a single level of delegation. Any agent on a coordinator's roster, the list in `subagents.predefined_agents`, must not have a `multiagent` configuration of its own. Catering lead has one, so it cannot be listed.

The design has to be flat. Event lead becomes the only agent with the top-level `multiagent` field (type `multiagent_20261001`), and the menu drafter, the cost estimator and any venue or music specialists go directly on its roster, which holds up to 20 entries. The hand-off rules from Catering lead's prompt move into Event lead's `system` prompt, which says what goes to whom and what Event lead keeps for itself.